**Redaction: what goes and what stays**

Redaction acts on one historical version in a Claude Managed Agents memory store (beta), where a version is the immutable record of a change to a memory. The content is scrubbed; the record of who did what and when survives. Its intended use is compliance work, such as removing leaked secrets or PII or fulfilling user deletion requests. One exception applies: the version that is currently the head of a live memory is not redactable.

```python
client.beta.memory_stores.memory_versions.redact(
    version_id,
    memory_store_id=store.id,
)
```

This Python SDK call takes the version's ID and the ID of its store.